**What exactly does `NobodyHardDeletesSlabVersions` do?** *It showed up in a policy diff for our Enterprise Frontier Safeguards bucket, and I have to explain it in the pull request.*

It's a statement in the bucket policy of a customer-owned Amazon S3 bucket set up for Enterprise Frontier Safeguards (EFS, in beta). Its effect is a denial of one action, `s3:DeleteObjectVersion`, under one prefix, `slab/`. The denial covers every person and every role, so it applies to your engineers and to Anthropic's roles alike. Its reach ends at that prefix: the bucket policy has no comparable statement for other prefixes such as `media/`. If your bucket uses `safeguards-data/`, the same protection applies to the `slab/` prefix beneath it.